`design_project_member_removed` (`DesignProjectMemberRemoved`) is the Claude Compliance API activity showing that a member's access to a Claude Design project was revoked. It is listed by `GET /v1/compliance/activities`. Three fields describe the removal: `design_project_id` gives the project the member was removed from (for example "design_proj_01HX..."), `principal_id` identifies the member, and `principal_type` gives its kind as "account", "compartment", or "trusted_service".